Industry landscape reports go out of date quickly, so Claude is instructed to record the date and flag any data that may be stale when it writes one. Two related instructions concern market sizing: every market size figure needs a citation to the research firm or methodology, and hype around total addressable market (TAM) must be kept distinct from the realistic addressable market. These instructions come from the sector-overview skill in Anthropic's anthropics/financial-services GitHub repository.